A memory tool call on the Claude API is a `tool_use` block, Claude's request to run a tool, with `"name": "memory"`. Its `input` carries a `command` and a `path`. On Claude 4 and later models, `view` on `/memories` lists the directory, while `view` on a file path such as `/memories/customer_service_guidelines.xml` reads that file.

```json
{
  "type": "tool_use",
  "id": "toolu_01C4D5E6F7G8H9I0J1K2L3M4",
  "name": "memory",
  "input": {
    "command": "view",
    "path": "/memories"
  }
}
```